**Q: Loopback means loopback, so port 8400 from the self-hosted Claude Managed Agents Compose stack can't be hit from our office LAN, correct?**

Check your Docker Engine version before assuming that. The Docker Compose stack does publish port 8400 on the Docker host's loopback address, `127.0.0.1`. Under some Docker Engine releases before 28.3.3, though, machines on the host's local network can reach a port that's published on loopback. Run Docker Engine 28.3.3 or later for this stack. If you want the port available somewhere other than loopback on purpose, set `CMA_PUBLISH_ADDRESS` in the `.env` file to publish it on another address.